Disk space is tight for a genealogy hobby site, so its developer plans to send scanned family letters to Anthropic, erase the local copies and pull them back whenever a member asks.

That plan fails with the Files API. An upload gives a `file_id` that Messages requests can reference many times, but the uploaded content cannot be downloaded again, and trying returns a 400 error. Download works only for outputs created by skills or the code execution tool, such as a family-tree chart generated from the letters.

Metadata shows which kind a file is. In Python:

```python
file = client.files.retrieve_metadata(file_id)
print(file)
```

A file is downloadable only when the result shows `"downloadable": true`. The scans will never show that, so the site has to keep its own originals and use the `file_id` only for letting Claude read them.